Having wired up many OAuth integrations, a developer named Wen expects to type a list of permissions somewhere while connecting his company's CRM to Claude. He can't spot such a box among the main fields and starts drafting a list anyway.

In the Claude Tag Salesforce connect form, that box is the **Scopes** field. It is optional and lives on the **Advanced** tab. Wen should leave it empty unless his Salesforce app requires specific scopes; only in that case does he open **Advanced** and enter them. To limit which objects and fields Claude reaches, he turns to Salesforce instead and assigns the app's integration user a Permission Set scoped to them, with read-only as the recommended starting point.